Full access to all of an MCP server's scopes is a side effect of testing a Keycloak realm for self-hosted Claude Managed Agents grants. One user in the realm is given every scope's role, and a person who can start sessions of the matching agent gains all of those scopes. That account is the test agent's user. The ordinary steps for adding an agent create it, and it has to be deleted whenever a round of testing ends.